A university lecturer wants a short example of one method doing too many jobs. The illustrative monolith in Anthropic's Code Modernization Playbook, a trading system shown before decomposition into microservices, provides one:

```java
@Transactional
public TradeResult executeTrade(TradeRequest request) {
  // Order validation mixed with risk checks
  if (!validateOrder(request)) {
    return TradeResult.rejected("Invalid order");
  }

  // Risk calculation embedded in order flow
  RiskMetrics risk = calculateRisk(request, currentPosition);
  if (risk.getVaR() > getAccountLimit(request.getAccountId())) {
    return TradeResult.rejected("Risk limit exceeded");
  }

  // Settlement logic intertwined with order execution
  Order order = new Order(request);
  db.insert("INSERT INTO orders VALUES (?)", order);

  // Synchronous settlement causing bottlenecks
  Settlement settlement = settlementProcessor.process(order);

  return TradeResult.success(order.getId());
}
```

A single `@Transactional` method mixes four concerns: order validation, risk calculation, order insertion and settlement. The risk step compares VaR (value at risk) with the account limit. Settlement is synchronous, so the method waits for it before returning success, and the code's own comment identifies that as the cause of bottlenecks.